**Postmortem: the spending nobody recognized**

*This is a fictional incident, set in March 2025.*

**Summary.** A translation company's Claude API costs rose for a week with no obvious owner, and one worker process hit rate limits on the Messages API.

**Finding the key.** The on-call engineer opened the Developer Console and grouped the Usage and Cost pages by API key, an option added on December 4, 2024. One key dominated. On the API keys page she sorted by the **Cost** column and checked **Last used at**. Both columns, and sorting by any column, came in the same December 4 release. The key belonged to a prototype that had never been shut down.

**Confirming the organization.** The company had two Anthropic organizations, and the prototype's configuration did not say which one it used. A logged response settled it. On February 10, 2025, the `anthropic-organization-id` header had been added to all API responses, carrying the ID of the organization associated with the API key in the request.

**Explaining the throttling.** The worker's internal limiter tracked one combined tokens per minute number. That limit had been replaced on November 20, 2024, by two: input tokens per minute and output tokens per minute. The prototype generated long translations, and the limiter had no separate view of output tokens.

**Actions.**

1. Record `anthropic-organization-id` in every service's response logs.
2. Rewrite the limiter with separate input and output counters.
3. Evaluate the Admin API, released November 21, 2024, which lets users manage their organization's resources programmatically, as a way to script organization housekeeping.